Managed settings are applied in Claude Desktop's Code tab, since Claude Code 2.1.300, when a gateway meets two conditions: Anthropic operates it, and it serves the session's hostname. That gateway also has to be reachable when the session starts. The gateway in question is the one named by `forceLoginGatewayUrl`.